**Getting extra directories back in a resumed Claude Code conversation**

Suppose a Claude Code session worked with a folder named `../shared`, added either at launch or partway through with the `/add-dir` command. After you exit and resume, that folder isn't added again automatically. Name it on the command line with `--add-dir`, whichever way it was first added:

```
claude --continue --add-dir ../shared
```

`claude --resume` needs the flag in the same way. Background sessions have two exceptions where you repeat no launch flags: opening one that is still running, and resuming a stopped one with `--bg` and its full session ID.